A new data engineer, Priyanka, tries to sign in from her terminal on her first day and gets `SELF_SIGNED_CERT_IN_CHAIN`. A colleague saw "Could not verify the gateway's TLS certificate" instead. Both errors come from `/login` in Claude Code against the company's Claude apps gateway, and they share a cause: the gateway's TLS chain is signed by a private certificate authority (CA) that isn't in the trust store of the machine running the CLI.

If IT has already installed that CA in the operating system's trust store, Priyanka needs a current runtime, meaning the native binary or Node 22.15 or later. Otherwise she sets `NODE_EXTRA_CA_CERTS` to the CA certificate PEM before launching:

```bash
export NODE_EXTRA_CA_CERTS=/path/to/company-ca.pem
claude
```

The prompt that shows the certificate fingerprint on first connection still appears after either fix.